A pub-quiz host app built on Claude Sonnet 5 changes its rules for the final round: shorter clues and a new scoring function. The developer read that instructions can be slipped into a running conversation without losing reuse of what came before, and plans to do that.

The feature is the mid-conversation system message, a `{"role": "system"}` message appended to the conversation so that the prefix held by prompt caching still matches. It is not available on Claude Sonnet 5, which leaves two options.

One is to migrate to a model that supports these messages. There the rule change goes in as message text, and the scoring tool goes in a `tool_addition` block, which needs the `inline-tools-2026-09-15` beta header and a platform that accepts it. The other is to stay and edit directly: changing the system prompt invalidates the system and messages caches, and changing tool definitions invalidates the entire cache.